**`sigv4` in parent-supplied sandbox credentials**

The `sigv4` block of `sandbox.credentials` covers three request forms: `streaming`, `presigned`, and `sigv4a`. When the block comes from parent settings, which an app such as Claude Desktop or an Agent SDK application passes when launching Claude Code, it is forwarded restriction-only. Claude Code keeps `deny` values and discards the rest. Merely defining a `sigv4` block in parent settings pins `streaming`, `presigned`, and `sigv4a` to `deny` together.